**On one of our servers, Claude Desktop keeps asking for my one-time code, and anything I type starting with `!` just fails. It's fine on other machines. Any idea why?**

Check whether that server's `sshd_config` sets `MaxSessions 1`, which limits each SSH connection to one session. When such a host also asks for a one-time code, Claude Desktop's SSH remote sessions behave exactly as you describe. You get a prompt at each sign-in for a connection or a terminal tab, and a device signs in at least twice every time it connects or reconnects. Commands that begin with `!` fail on that kind of host. Run your commands in a terminal tab instead, and expect a code prompt when the tab signs in.